Preventing formula errors in a financial model means looking for several specific faults: a wrong cell reference, a range that is off by one, a formula that is inconsistent between projection periods, an unintended circular reference, or a calculation untested on edge cases like zeros and negative numbers. A check for each of these five is listed for Claude in the `xlsx` skill, part of the Excel demo agent in Anthropic's claude-agent-sdk-demos repository.